An analytics product lets Claude write code that calls a slow `export_warehouse` tool. The developer replies that the export is still in progress, and the Messages API returns a 400 error containing ``a `tool_result` for a call made by a program``.

When code that Claude wrote makes the call, the feature in play is programmatic tool calling. A call made by code can't be async, so a result with `status: "running"` is rejected, and a final result has to take its place.

To let this slow tool report a running result in future, the developer changes who calls it. The tool's `allowed_callers` field is either left out or set as follows:

```json
"allowed_callers": ["direct"]
```

Claude then calls `export_warehouse` directly, and a direct call to a custom tool can be async.